The anthropics/claude-code-playground pre-flight checklist (`_template/PREFLIGHT.md`) includes an item on data that must stay out of an entry. Its wording is: "No customer data, internal metrics, internal benchmarks or evaluation results." Like every item on the list, it is checked for each entry before a pull request is opened, and a contributor who cannot give it a clear yes is told to stop and ask.